A research assistant inherited a Python 2 tool on a lab machine that cannot install new packages. She worries that an automated migration would announce success without running anything.

The beets trial of the code-modernization plugin for Claude Code involved a similar limit. beets is about 19,000 lines of Python 2, and the move was to Python 3. Only 3 files in the whole tree failed to compile on Python 3, which made the job an uplift (the same technology on a newer version, keeping the code) and not a rewrite. No existing test could run on Python 3 yet, and the test machine's package index refused the packages those tests need. The plugin reported that and did not claim a pass. It also extracted 21 rules for the tagging module, 4 of them critical.